**Questions and answers: counting tokens before a Claude API request**

*When should an app count tokens first?*
Count first when the length of a request is out of your hands. An app that accepts any PDF for summarizing might receive a two-page memo from one person and a 500-page manual from another. Token counting, done with `client.messages.count_tokens()`, gives the app the number of input tokens ahead of time, so it can hold back a request that is too long for the model or too expensive.

*Does counting add to the bill?*
No. Token counting in the Claude API is free.

*Will counting every request eat into my rate limit for messages?*
It won't. Token counting has one rate limit and sending messages has another, so calls to `count_tokens()` leave your limit for sending messages untouched.

*What does "too long for the model" mean?*
Each Claude model has a context window, which is the most tokens it can take in one request. That total includes Claude's answer as well as the input. A request that is too long for the model fails.

*How large is the context window of Claude Opus 5.5?*
Claude Opus 5.5, named `claude-opus-5-5` in API calls, has a context window of 1 million tokens.

*Can my app accept inputs right up to 1 million tokens on that model?*
Set the limit lower. Since the answer shares the context window with the input, the input token limit that your app enforces has to stay below the window and leave room for what Claude writes back.